Which regulator enforces an AI law, what penalties it carries, and whether there is a private right of action together make up its enforcement mechanism. Its substantive duties may involve transparency, documentation, human oversight, bias testing, registration, incident reporting and vendor flow-down. Its risk tiers may run from prohibited through high-risk and limited-risk to minimal. Claude is told to research all three topics for each regime under reg-gap-analysis, a skill in the ai-governance-legal plugin in Anthropic's GitHub repository anthropics/claude-for-legal.